The skill-development skill in the plugin-dev plugin says to keep SKILL.md, a skill's main file, lean, with a target of 1,500-2,000 words for the body. Detailed content moves to the references/ directory, and the skill suggests a file for each kind. Detailed patterns go to `references/patterns.md`, advanced techniques to `references/advanced.md`, migration guides to `references/migration.md`, and API references to `references/api-reference.md`.